**Q: Claude Code's `/steward` watch reports "Cannot prompt because user interactivity has been disabled". I assume I have to set up a git credential helper?**

You already have one. During a watch, Claude's ongoing work on a pull request under `/ship` or `/steward`, that message means git needed a sign-in for the remote and couldn't ask you, and this particular wording appears when git has a credential helper in place. What remains is to sign in. Open a second terminal in your checkout, run the command below, and enter your sign-in when git asks for it:

```shell
git push --dry-run --no-verify origin HEAD
```